The Node.js team behind a furniture store's support agent needs a container entrypoint that serves exactly one conversation and saves the agent's customer notes even when stopped early. They use Claude Managed Agents (beta) with a self-hosted environment, meaning tool execution happens in their own containers, and the notes live in a memory store that the worker syncs with Anthropic.

The TypeScript SDK's `EnvironmentWorker` fits. Its `handleItem()` method services one already-claimed work item without polling, reading IDs and the per-session secret from the forwarded `ANTHROPIC_*` variables. Given an SDK `client`:

```typescript
const controller = new AbortController();
process.once("SIGTERM", () => controller.abort());
process.once("SIGINT", () => controller.abort());

await new EnvironmentWorker({ client, workdir: "/workspace", signal: controller.signal }).handleItem();
```

The two `process.once` handlers are necessary because the worker registers none itself. Aborting the `signal` cancels the worker, and a cancelled worker still uploads changed memory files. A killed process performs no teardown.